A choice between annual and monthly billing exists on two Claude plans, Pro and Team. Subscribers to Max or Ultra have only a monthly cycle, and Enterprise customers have only an annual one. An organization that needs more seats partway through its term can add them on Team or Enterprise. As for payment, a credit card works on any paid plan, while paying by ACH requires Enterprise, either self-serve or sales-assisted.